**Q: Our admin added a `client` usage tag in Claude Desktop on 3P. Where do I enter it for my project, and can one chat inside that project use a different client?**

You fill in a project's tags when you create the project, and also in the **Tags** section of the project's page. A single chat inside the project can't differ: everything in the project gets the project's tags and can't have others. If your administrator set the tag's `required` field to `true`, you must give it a value before the project can be created. Usage tags, the labels that let your organization see what work costs, are in beta and require Claude Desktop 18.57950.1 or later.